Custom widgets in Claude for iOS (beta on Pro, Max, and Ultra) can't use:

- Claude Docs, including documents and sheets (Google Sheets works)
- Claude Data
- Zapier, Square, and Amazon Selling Partner
- Connectors that start Claude Code sessions
- Most finance, health, or fitness apps, such as QuickBooks, TurboTax, Credit Karma, Stripe, and Strava

A widget that needs one says so, for example "Can't use Stripe." Finance, health, or fitness information can still arrive through a connector the user adds, a website, or an email.